The `office_agent.*` counter namespace holds the metrics of Claude for M365, the Claude add-ins for Excel, PowerPoint, Word, and Outlook. These counters route to Anthropic only, so a custom OpenTelemetry collector, one that your organization operates, is sent no metrics. There is a single overlap between the counters and the trace data: token usage also appears in the spans, recorded as the `office_agent.token.usage` span event. No other counter is repeated there.